A caterer named Wes has never linked his email account to Claude and would like to answer this season's applicants for serving staff tonight. He assumes he will get a lesser result.

The hiring-screener skill in Anthropic's Small Business plugin says otherwise. When no mail connector (a link that lets Claude send from the owner's email) is available, the deliverable is the same grouped list of candidate messages that the owner would otherwise approve for sending. Every message appears in full, labelled with its recipient, ready for the owner to paste and send.

The skill states that nothing about this is degraded, because "the writing and the sorting were the work." For Wes, the remaining job is mechanical: open his own mail, go through the invites, holds and declines, and paste each message to the person named on its label.